An MCP server that a user added through `claude_desktop_config.json`, or a desktop extension, can be blocked in a local Code tab session of Claude Desktop while going unchecked in Chat and Cowork. That is the default in Claude Desktop v5.1231.0 or later, which applies the administrator's managed `allowedMcpServers` allowlist and `deniedMcpServers` denylist to those servers only in local Code tab sessions. Even in the Code tab, a blocked server can reach a session that began before the app had fetched server-managed lists.